The Common Room plugin's roi-attribution skill specifies how Claude filters CRM date fields, such as an opportunity's created or close date. The operators to use are `between`, `after` and `before`, with ISO dates as values. For `max`, Claude supplies the day after the window's last day; if the window is end-exclusive, its own `end` date serves as `max`. The skill also warns that `op: "in"` with a duration returns nothing on these fields.